**Comparing the C++ Wrapper, the Blueprint Wrapper and the Native Zoom Meeting SDK**

A developer who embeds Zoom meetings in Unreal deals with three method surfaces: the native Zoom Meeting SDK and two Unreal wrappers over it, one for C++ and one for Blueprint. The "Unreal Lifecycle Workflow" document in the Meeting SDK skill of the Zoom plugin (`partner-built/zoom-plugin` in Anthropic's knowledge-work-plugins GitHub repository) flags two ways in which these surfaces differ.

| Comparison | What the Zoom plugin's document warns |
|---|---|
| C++ wrapper against Blueprint wrapper | The methods available differ between the two |
| Wrapper against native SDK | Some wrapper methods are modified or newly introduced relative to native method behavior |

The first row concerns whether a method is present in a given wrapper. The second concerns how wrapper methods relate to the native SDK, and it applies to some methods, not to all of them.

Alongside these differences, the document sets out a single core sequence for Unreal integrations. It starts with plugin/wrapper initialization at Unreal project startup, moves to SDK init and auth over the JWT/signature path, and continues into the join/start flow. The fourth stage is in-meeting event handling, and the fifth is cleanup with session/resource release.

The wrapper appears by name in two of those five stages. It is initialized in the first, and in the fourth its event interfaces carry the handling of events that occur during a meeting. Once that handling is over, the lifecycle ends by cleaning up and releasing the session along with its resources.